**Upgrading from Claude Opus 4.5 to Claude Opus 5.5 this sprint. Should `interleaved-thinking-2025-05-14` come along with the migration?**

Claude Opus 5.5 isn't among the models that require it. That header is required for exactly two models on the Messages API, Claude Haiku 4.5 and Claude Opus 4.5, and both also need the deprecated extended thinking.

Interleaved thinking, meaning Claude's reasoning between tool calls, has Available status for Claude Opus 5.5. Claude Sonnet 5 and Claude Haiku 5.5 are in the same position: Available, and not named as needing the header. On the Messages API the feature is on by default as part of adaptive thinking. Any requests that you leave on Claude Opus 4.5 still depend on the header together with extended thinking.